Cost questions about the Claude API map to specific ready-to-use partner integrations. To see which Jira work items account for usage and cost, a team can connect Tempo. Tracking and forecasting costs on a cloud intelligence platform is the role of CloudZero. Two FinOps platforms are also available: cloud and AI cost management comes from Harness, and observability of LLM cost and usage comes from Vantage.